**If a deal's settings disagree with my house settings in the corporate-legal plugin, the deal's settings win, right?**

Yes. When you run the cold-start-interview skill with `--new-deal`, the corporate-legal plugin from Anthropic's claude-for-legal repository writes your answers to a file kept for that deal:

```
~/.claude/plugins/config/claude-for-legal/corporate-legal/deals/[code-name]/deal-context.md
```

The plugin's skills read two files. The plugin config holds the house approach, and `deal-context.md` holds what applies to this particular deal. Where the two conflict, `deal-context.md` takes precedence. A deal recorded with a side or threshold different from the house default is therefore handled according to the deal file.